The `ReviewExpiryDays` setting, spelled `review_expiry_days` in Terraform, is the only value you can set yourself in the Amazon S3 setup file for customer-owned storage with Enterprise Frontier Safeguards (EFS, in beta). It counts the days after which Safety Case files and your team's responses expire. The highest accepted number is 9,999, and the default is 2,555, which is about 7 years. Summaries follow an extra rule: one expires after 28 days whenever that comes sooner than the configured number.